**Finding Anthropic's certifications and compliance reports**

A reviewer assessing Claude Desktop on 3P, the third-party mode where the customer configures the inference provider, may ask which certifications Anthropic holds and where its compliance reports can be found. Anthropic directs those questions to a dedicated site. The address is trust.anthropic.com, and the site is called the Anthropic Trust Center.